A developer for an agricultural equipment dealer hashes Anthropic access events by passing the whole API object through a cleanup helper. The helper keeps every key it finds, drops missing ones, and turns empty strings into nulls. Verification fails.

Each habit breaks a rule of the Access Transparency transparency log, in beta for eligible customers on the Claude Compliance API. A leaf, the hashed form of an event, contains only its version's field set:

- Served fields outside that set are ignored. `workspace_uuid` and `transparency_log_leaf_index` appear on the Activity Feed event but stay out of the leaf.
- A required field that the event omits or serves as `null` enters as `null`. An event with no `workspace_id` yields `"workspace_id":null`.
- An empty string is distinct from `null`, so `""` stays `""`.

The helper should loop over the version's required field names instead of the keys in the response.